By default, a GitHub repository mounted in a Claude Managed Agents session (beta) lands in `/workspace/<repo-name>`, so `https://github.com/org/frontend` ends up in `/workspace/frontend`. To clone into some other directory under `/workspace`, set the optional `mount_path` field on the `github_repository` resource (`mountPath` for Java and PHP, `MountPath` for C# and Go). This Python entry picks a different directory:

```python
{
    "type": "github_repository",
    "url": "https://github.com/org/frontend",
    "mount_path": "/workspace/web",
}
```